# Briefing for teams adopting oncall-kit: the runner-infra reference

**What the file is.** `skills/triage/references/runner-infra.md`, in Anthropic's anthropics/oncall-kit repository on GitHub, shows what a triage reference for CI runner-infrastructure failures looks like. The kit is a reference implementation that is not maintained and does not accept contributions.

**What not to take literally.** The content is made up for the kit's "webshop-CI" universe. The Mine phase of `oncall-setup` drafts the real reference from your own past incidents. If your on-call never handles this class of failure, delete the file.

**How the example sequences an investigation.** It sets four first checks, to be run in order until the timeline explains the symptom. The first scopes the problem by runner class. The second looks for a provider stockout, meaning the cloud provider is out of a machine type. The third lays out a timeline of runner-image updates, pool-size changes and scheduler deploys in the window. The fourth is a reading of one dead job's full log.

**Where known causes live.** The example lists none inline. It says to check `lessons.md` for entries carrying the `#runner-infra` tag before theorizing.

**When the example wakes someone.** Two situations are page-severity per `ONCALL.md`: every runner class is down, or queue age is blocking every merge. A stockout ranks lower and receives a business-hours ping together with status communication, on the grounds that "paging won't make machines exist."